**I'm parsing the response from the Anthropic organization webhooks list call by hand. What do `has_more` and `last_id` mean?**

They control paging. `GET /v1/organizations/webhooks`, part of the organization webhooks beta on the Claude API, gives you at most 20 endpoints unless you set `limit`, which goes up to 100. A `has_more` value of `true` means another page exists. To fetch it, copy the response's `last_id` into the `after_id` parameter of your next request.

Your parser should also handle an organization that has no endpoints, which gets an empty list:

```json
{
  "data": [],
  "has_more": false
}
```

In the Python SDK, the equivalent call is `client.beta.organization.webhooks.list()`.